**How to start running Claude Code sessions in parallel**

A parallel session is a further full Claude Code instance that handles a separate task. These steps take you from one session to several.

**1. Check the prerequisites.** You need a CLAUDE.md file, because every session reads it. A feedback loop, meaning a way for a session to verify its own work, is helpful too, since such a session needs less of your supervision.

**2. Check the infrastructure.** The project has to be a Git repository, because worktrees are what isolate the sessions. Tune the permission settings as well, so that no session sits at an approval prompt for a command your organization regards as safe.

**3. Divide the work by file.** Take the plan you produced in plan mode and look for pieces that are independent. Tasks that touch different files can run side by side. Tasks that share files belong in a single session, where they run one after another.

**4. Give each parallel task a worktree.** A worktree is a separate checkout on its own branch, and it prevents sessions from colliding on files. In the first terminal, run:

```
claude --worktree feature-auth
```

In a second terminal, run:

```
claude --worktree fix-rate-limit
```

**5. Begin small.** Two or three sessions is a sensible number to start with. The practical upper limit is the number of streams you can review properly. Open another session only while your review is keeping pace with what the existing ones produce.